**`client.Beta.Webhooks.Unwrap` (Go SDK, Claude Managed Agents)**

`Unwrap`, in the Go SDK's beta namespace, processes an incoming Managed Agents webhook. It takes the raw request body and the request headers, verifies the signature with `ANTHROPIC_WEBHOOK_SIGNING_KEY`, and parses the event. The call returns the event and an error. The handler then switches on `event.Data.Type`. Below, `r` is the incoming HTTP request and `rawBody` is its raw body.

```go
event, err := client.Beta.Webhooks.Unwrap(rawBody, r.Header)
if err != nil {
    return
}
switch event.Data.Type {
// one case per event type the handler supports
}
```